**Where a Claude skill's process is written down**

No Claude skill, the playbook that teaches Claude a workflow, can do without a file that lays out how the work gets done. That file opens by stating what the skill is called and what it does, then continues with clear directions for carrying out the task. This required instruction file is named SKILL.md.